**How do I make Claude Opus 4.8 less wordy?**

Ask for brevity in your prompt. An instruction like this one reduces verbosity:

```text
Provide concise, focused responses. Skip non-essential context, and keep examples minimal.
```

When you notice a specific habit, such as over-explaining, you can add further instructions aimed at it. How you frame them matters: with Claude Opus 4.8, positive examples that demonstrate the level of concision you want tend to work better than negative examples or instructions about what not to do. A sample reply at the right length is therefore usually a better addition than a list of prohibitions.